# Removing a memory while self-hosted sessions are still using the store

A curator wants to retire an outdated memory, `old-pricing-notes.md`, from a memory store. Sessions of Claude Managed Agents (beta) are running in self-hosted sandboxes with that store attached, and each one's worker keeps a local copy that it syncs with the store.

**Step 1: check how the sessions attached the store.** From a store attached with `access: "read_only"`, the worker uploads nothing, so such a session cannot bring the memory back. Sessions using `access: "read_write"` can.

**Step 2: recognize that the deletion may be half of a conflict.** A conflict arises when the store's copy and the sandbox's copy of one memory both differ from what they were at the previous sync, and a removal is counted among those differences. If an agent edited `old-pricing-notes.md` in that window, the curator's deletion collides with the edit.

**Step 3: expect the edit to prevail.** At that session's next sync, the worker builds the memory anew from the agent's changed file. The curator's deletion is undone.

**Step 4: verify later.** Look at the store again once the running sessions have synced. Workers sync after tool calls rather than on a timer, so the wait has no fixed length.

**The mirror case.** The same preference for content applies when the roles are swapped. If the agent deletes its local file while the curator edits the memory in the store, the worker writes the curator's version back into the sandbox and the agent's deletion is lost.

| Who deletes | Who changes | What remains after the sync |
| --- | --- | --- |
| Curator, in the store | Agent, in the sandbox | The agent's content |
| Agent, in the sandbox | Curator, in the store | The curator's content |